**Callers and agents: two directions of access control in Claude Managed Agents**

Traffic in a Claude Managed Agents (beta) deployment runs in two directions. Your systems send requests to the Claude API, and the agent reaches out from its sandbox. IP allowlisting deals only with the first direction.

The feature, itself in beta, makes covered endpoints turn away any request whose address is not on your organization's list. Endpoints for agents, sessions and vaults are among those covered. It suits an organization whose requests come from fixed public IP addresses under its own control. Managed Agents is also offered on Amazon Bedrock, Claude Platform on AWS and Claude Models on Google Cloud (Anthropic managed), but for Managed Agents the allowlist functions on the first-party Claude API alone.

On the covered Managed Agents endpoints, the check applies to both ways of authenticating: an API key and an access token from Workload Identity Federation. A leaked key or token therefore becomes much harder to use there.

Agents fall outside the list. A session in a cloud environment has no address to enter, even when a scheduled deployment launched it, so its reach is restricted separately, by setting the environment's `networking.type` to `limited` with only the hosts it needs. The allowlist also cannot be trusted to contain an agent that holds a Claude API key or Claude API access token. Give the agent neither, not even through a vault.

Workspaces separate your workloads from each other. Put workloads of different trust levels in different workspaces and tie each to one: by a Workload Identity Federation rule enabled only there where possible, or else by an API key scoped to it. A workload that can access several workspaces can act in all of them. On Google Cloud, where an IAM role spans every workspace in a project, use separate projects.